An admin of all the organizations linked to yours in the Verification Portal for Claude Platform can link a cloud account when you can't, and Anthropic support is the alternative contact. Stay in your current organization while you arrange this. A link created from another organization, chosen only because it shows **Link account**, isn't one you can move later. The notice that signals this situation is “You have view-only access here”.